Each entry in `enforcement_actions`, a field of a Claude API user profile, describes one open action with five values: `type` (`restriction` or `ban`), `id`, `reason`, `opened_at`, and `expires_at`, which is a time or `null`. Ended actions aren't kept there. After a `user_profile.enforcement_action_resolved` event, defined in the organization webhooks beta but not being sent by Anthropic, the resolved action is gone from the list.